Should a team add a second model before it has looked at caching? On the Claude Platform, no. Caching leads, followed by the 1-hour cache duration. Input trimming, tool search and data files through code execution come next, then the Batch API, a prompt audit against the current model and a model upgrade. Lower effort, re-running failures, shorter answers and a higher `max_tokens` follow those. Only then do the two multimodel designs arrive, advisor before orchestrator, and fast mode closes the list. That sequence is Anthropic's recommended order for trying cost levers.